Users of the official C#/.NET SDK for the Claude API import their helpers from one curated surface, and the contributor guide CLAUDE.md in anthropics/anthropic-sdk-csharp asks that new internal plumbing not be placed directly in it. A developer who wants the tool runner finds it in one of that surface's public sub-namespaces, `Anthropic.Helpers.Beta`. The curated surface itself is the `Anthropic.Helpers` namespace.